The clinical-trial-protocol skill in Anthropic's anthropics/healthcare repository defines the dispensing and accountability content of protocol Section 6.3. Dispensing involves pharmacy verification and double-check procedures. Tracking relies on drug accountability logs and subject ID assignment. Documentation records the date dispensed, quantity, lot number and expiration date. Claude also writes procedures for returning and reconciling unused product, for destroying expired or unused product, and for an audit trail kept for regulatory inspection.